**Will an unscannable update take away a plugin people already use?**

*Our staff rely on a plugin from our synced marketplace every day. If someone commits files the content scan can't check, do they lose it?*

For a plugin that already exists in your Claude Enterprise marketplace, with content scanning on, the update is skipped if the synchronization finds the problem. The served version, meaning the one members receive, does not change, so they continue with what they had.

First-time plugins are handled another way. A plugin that is new to the marketplace is stored, but its scan ends `errored`, and that result withholds it from members. The Plugins API's marketplace validation won't list such files as errors beforehand in either case, because validation runs no content scan.